Many organizations block Marketplace installs by default, which keeps staff from adding the Claude sidebar to Docs, Sheets, and Slides. To leave user installs blocked, a super admin can use admin install, since the block does not stop it. To let people self-install, an admin opens Apps, Google Workspace Marketplace apps, Settings in the Google Admin console, picks "Allow users to install and run only allowlisted apps," and adds Claude under Apps list, Allowlist app. Either route makes the beta of Claude for Google Workspace available.